`additionalRedirectReferrerHosts` is a string attribute of `bootstrapOidc`, the Claude Desktop on 3P key that names the OpenID Connect provider for the bootstrap sign-in. It lists hostnames, separated by spaces, that the app accepts as the referrer of the sign-in callback in addition to the authorization URL's host. If a callback is rejected because of its referrer, the app log names the rejected host, and that hostname belongs in this attribute. The values shown are placeholders.

```json
{
  "clientId": "example-client-id",
  "issuer": "https://idp.example.com",
  "additionalRedirectReferrerHosts": "login.example.com sso.example.com"
}
```